**Scope**

**Scope** is the OAuth field of a Claude Desktop managed MCP server that lists the scopes for the authorize request, separated by spaces. It is required when the entry uses **Tenant ID**, **Omit resource parameter**, **Auto-connect** or **Auto-connect with your identity provider**. In every other case it is optional. When the field is left empty, Claude Desktop requests the scopes that the server advertises. The field appears with **OAuth** set to **Bring your own client**.